The cluster, the Azure identity and the service account are all ready, and a small team now has to write the pod manifest for its gardening-question answerer on Azure Kubernetes Service (AKS). To reach the Claude API through Workload Identity Federation (WIF) with Entra Workload Identity, the pod has two requirements. It carries the label `azure.workload.identity/use: "true"`, and its `serviceAccountName` points to the service account annotated with the managed identity's Client ID. With both in place, the `azure-workload-identity` webhook supplies three environment variables: `AZURE_FEDERATED_TOKEN_FILE`, `AZURE_CLIENT_ID` and `AZURE_TENANT_ID`. The first is the path to the Kubernetes-projected service account token.

```yaml
apiVersion: v1
kind: Pod
metadata:
  name: inference-worker
  namespace: inference
  labels:
    azure.workload.identity/use: "true"
spec:
  serviceAccountName: claude-inference
  containers:
    - name: app
      image: your-registry/inference-worker:latest
```